The dsar-response skill in Anthropic's privacy-legal plugin uses the tag `[settled]` for model-knowledge citations that are stable, well-known and unlikely to have changed. One of its examples is the 45-day CCPA response window under § 1798.130(a)(2), taken as a concept. The tag does not remove the need for checking: a `[settled]` citation should still be verified before filing, though at lower priority than the skill's `[verify]` and `[verify-pinpoint]` tiers.